**Q: Aren't "other specified" and "unspecified" just two names for the same catch-all? I've been using them interchangeably.**

They are different, and Anthropic's icd10-cm-skill in the Claude for Healthcare plugin keeps them apart. "Other specified" ICD-10-CM codes (.8, .59) are used only when the note names a specific subtype that has no code of its own. The clinician has given detail, but no dedicated code exists for it.

Unspecified codes cover the case in which the note gives no subtype at all. The skill's instruction for that case is direct: with no subtype documented, the code is unspecified, not "other." The deciding question is whether the note names a subtype.